The active profile is what the Anthropic Terraform provider picks up at a terminal after you run `ant auth login`. Every login marks its own profile as active, so no environment variable has to point to it. A login can still lose: any variable that sits earlier in the provider's credential lookup order, `ANTHROPIC_API_KEY` for example, is used for the Claude API in its place. Unset such a variable before running Terraform.